**Where to take a Claude Opus 5.6 eligibility question**

Most organizations that want Claude Opus 5.6 with zero data retention begin with their account team. That holds for platforms offering Claude to their own customers, for organizations using Claude through a cloud provider, and for other organizations with an Anthropic account team, checked in that order with the earliest match deciding which rules apply. The last case, having no account team, leads to a Verification Portal application, except for organizations that already qualify for Enterprise Frontier Safeguards. Together these make up the four eligibility cases for legacy zero data retention (Legacy ZDR).